**Q: How do I make an Agent SDK hook fire for a tool from my MCP server?**

Write the matcher in the form `mcp__<server>__<action>`, with double underscores between the parts. In the Claude Agent SDK, the server part comes from the key you gave that server in your `mcpServers` configuration, spelled the way the MCP tool naming convention describes.

Suppose you registered a server under the key `inventory` and it offers an action called `lookup`. This Python configuration runs `my_callback`, a hook callback you define, before each call to that tool:

```python
options = ClaudeAgentOptions(
    hooks={
        "PreToolUse": [
            HookMatcher(matcher="mcp__inventory__lookup", hooks=[my_callback])
        ]
    }
)
```

If the hook never fires, compare the server part of the pattern with your `mcpServers` key first.